Storing a replacement token in `data/connect-token` isn't the last step for a Claude Enterprise MCP tunnel on Docker Compose. The client still has to be recreated, and its log has to pass two checks: `relay authenticated` is present, and an `at capacity` line is absent. From the deployment directory, recreate and then inspect the `tunnel-client` service:

```bash
docker compose up -d --force-recreate --no-deps tunnel-client
docker compose logs tunnel-client
```